**What `refusing to apply` means in the road trip planner**

A resource that someone changed or archived in the Console causes the message `refusing to apply` during provisioning of the road trip planner, a Claude Managed Agents quickstart in anthropics/claude-quickstarts. Claude should not jump to `--force`: the project's `CLAUDE.md` says the user must see the reason first. Without such a conflict, edited files are published onto the existing resources each time `ant apply` is re-run.